**Turning on SharedArrayBuffer for a web Zoom meeting**

Getting SharedArrayBuffer, the browser feature behind HD video in the Zoom Meeting SDK for Web, is a matter of what the server sends. The response must carry two HTTP headers, one setting the opener policy to `same-origin` and one setting the embedder policy to `require-corp`. For Vite users, the place to add them is the `server.headers` object of `vite.config.ts`. Their exact form is shown here.

```
Cross-Origin-Opener-Policy: same-origin
Cross-Origin-Embedder-Policy: require-corp
```